A page from the legacy Claude Enterprise endpoint `GET /v1/organizations/analytics/user_cost_report` can hold more rows than the requested `limit`. This happens when a user's cost is split by `cost_type` or `token_type`, because those extra rows are not counted. Splits by `product`, `model`, `context_window`, `inference_geo` or `speed` are counted against `limit`. All of these breakdowns are requested through the `group_by[]` parameter, whose accepted values match those of the bucketed `/cost_report` endpoint.